**Q: I'm curious who actually builds the AI-assisted prototypes at Spotify. Mostly designers and product managers, or engineers?**

Boris Cherny asked Niklas Gustavsson nearly the same thing in Spotify's Office Hours interview, and the answer was "everyone, up to our co-CEOs." Gustavsson, Spotify's Chief Architect and VP of Engineering, said the co-CEOs had prototypes in Spotify's internal app store for prototypes at the time of the conversation. A number of senior executives had built prototypes that he described as good, based on ideas they had always had in the back of their heads. They have an entire engineering team that could build those ideas, but that team is focused on other things. He summed up the effect this way: "It allows you to test out an idea in a day instead of weeks or months."